To decide which Claude model new Claude Tag sessions begin on in Slack, first decide how wide the choice should reach. For one channel or one workspace, find its page on the **Channels** tab under **Claude's access** and open **General**. For the entire organization, stay on the main admin page at `claude.ai/admin-settings/claude-tag`, which has a row for it. At each of these levels, called scopes, the control is the **Model** setting.